**Q: Legacy job pinned to Claude Opus 4.6. What's it allowed to consult through the advisor tool?**

Sixteen models. The advisor tool (beta) has the executor, here Claude Opus 4.6 in the top-level `model`, ask an advisor model for strategic guidance partway through generation. Accepted advisors, by family:

- **Mythos and Fable:** 5.2, 5.1 and 5
- **Opus:** 5.6, 5.5, 5, 4.8, 4.7 and 4.6 (`claude-opus-4-6`)
- **Sonnet:** 5.6, 5.5 and 5
- **Haiku:** 5.5

Claude Sonnet 4.6 is the omission to notice. Claude Haiku 5.5 may advise Opus 4.6, while `claude-sonnet-4-6` in the tool definition's `model` field makes an invalid pair, which the Messages API rejects with a `400 invalid_request_error` that names both models.